**Q: Wasn't MCP's HTTP+SSE transport deprecated ages ago? I saw it listed again in the 2026-07-28 changes and got confused. We still have one service on it.**

You remember correctly: the HTTP+SSE transport has been deprecated since Model Context Protocol (MCP) protocol version `2025-03-26`. What revision 2026-07-28 did, through SEP-2596, was reclassify it as Deprecated under the feature lifecycle policy adopted in that revision. Under that policy, a Deprecated feature is still part of the specification but is scheduled for removal, and new implementations should not adopt it. Plan to migrate your remaining service to the Streamable HTTP transport, which is the named replacement.